Detailed guidance on developing a research idea is in `01-intuition-pumps.md`, `02-risk-assessment.md`, `03-optimization-function.md` and `04-parameter-strategy.md`. For troubleshooting a project, the relevant files are `05-decision-tree.md`, `06-adversity-planning.md` and `07-problem-inversion.md`, with `04-parameter-strategy.md` used again. All of them are among the contents of the `references/` folder of scientific-problem-selection, a skill in the bio-research plugin of Anthropic's GitHub repository anthropics/knowledge-work-plugins.